**Q: Token lookup in the Nansen plugin for Claude: what do I get?**

The Nansen plugin, a crypto analytics plugin in the Claude marketplace, lists lookup of any token among its capabilities. A lookup covers six market measures: price, market cap, supply, holders, volume and liquidity. It also covers two scores that come from Nansen itself, its quantitative momentum score and its quantitative risk score. A single conversation with Claude could therefore ask for a token's market cap and liquidity and then for how Nansen scores its momentum and risk. The plugin's data tools, which include `token_info` and `token_quant_scores`, are read-only and use Nansen API credits.